`workspace:developer` is the scope that a Workload Identity Federation token carries when a workload makes onboarding calls for Enterprise Frontier Safeguards (EFS) on Claude Platform. Onboarding calls are the user profile and eligibility list calls that onboard a customer of a company offering EFS. The federation token is the credential for workloads. When you make the same calls from your own machine, use CLI sign-in instead.